Analyzing cases, identifying winning arguments and delivering verified citations across multiple jurisdictions and languages are the tasks that one arbitration listing in the Claude marketplace says it supports. The listing credits this to a combination of Jus AI's agentic intelligence and "the world's largest curated arbitration database", a claim made by Jus Mundi for Jus AI by Jus Mundi (Light Mode).